An analyst named Farah requests a market report from her firm's assistant. It checks on the job once, announces that it is waiting, and goes silent until she types something else.

SEP-1686, the Model Context Protocol (MCP) Tasks proposal created 2025-10-20, reported this symptom for deep research tools split into `create` and `get` tools. The agent sometimes called `get` once, ended its turn claiming to be "waiting", and could not resume until a new user message arrived. Expiration became harder too, because nobody could predict when the client would retrieve the result.

Farah's developers can look at tasks, which wrap a request and make the requestor responsible for polling. In the SEP-1686 design, an optional `keepAlive` says how long the requestor would like results kept after completion. This was the experimental `2025-11-25` feature; the draft specification moves tasks into the `io.modelcontextprotocol/tasks` extension (SEP-2663).